**We've charted 2025 revenue versus the economy in Claude Cowork. Can it go back further if I have the old decks?**

Yes. If you have older board decks, Claude Cowork reads those too and builds a multi-year comparison. Send a follow-up prompt in the same conversation that says which years you have and where the files are kept, such as an archive folder:

```text
I also have 2024 and 2023 board decks in the archive folder. Pull those
and extend the chart to show a 3-year trend of our growth vs the economy.
```

Claude extends the chart to show the longer trend. For a task started from the Claude Desktop app, the app has to be open for Claude to read those local files.